Tomasz is the only security engineer at a company that makes software for gyms. Before approving a tool for the developers' Claude Code setups, he asks what kinds of checking Claude could draw on: only the team's own code, or also third-party components and leaked keys?

For the Semgrep plugin, the answer lies in its connection to Semgrep's MCP server (MCP stands for Model Context Protocol). That connection gives Claude access to Semgrep's full analysis capabilities, which include three named kinds:

- SAST, or static application security testing.
- SCA, or software composition analysis.
- Secrets detection.

Those three match his list: SAST examines source code, SCA examines the components that software is built from, and secrets detection looks for exposed credentials. A developer gets started by installing the plugin and running `/semgrep-plugin:setup_semgrep_plugin`, which configures Semgrep and authenticates the account.